**Self-hosted Claude Managed Agents server won't boot after I added a few settings. Which kinds of entries are fatal at startup?**

Check three things. First, an unknown key: the server doesn't start if its YAML settings file contains one, and the error tells you where the key is, so a typo is quick to find. Second, a misplaced setting: anything labeled "Environment only" stops startup when it appears in the file, and has to move to an environment variable. Third, a mismatch: some settings work only with one provider, store, or secret manager and carry a label such as "`bedrock` only". Setting one of those while you use a different provider, store, or secret manager also keeps the server from starting, so remove it.